**Q: Does Anthropic have a command-line tool? I'd like to poke at the Claude API from my terminal without writing a script every time.**

Yes. The Anthropic CLI is invoked as `ant`, and it exposes every Claude API resource as a shell subcommand. Agents, environments, skills, vaults, files, sessions and events can all be reached from a terminal or a CI job. Because `ant` calls the same API as the Anthropic SDKs, nothing is off limits to it. It fits best for defining, configuring and debugging fairly static resources such as agents and environments, with calls like `ant apply`, `list`, `retrieve` and `archive`. Dynamic, per-task work such as running sessions usually belongs in application code through an SDK.